**About to port an order-lookup agent with function calling to Claude, still on the OpenAI SDK. Any traps to know about before I start?**

Two stand out in Anthropic's OpenAI SDK compatibility layer.

The quiet one is `strict`. The layer ignores that function-calling parameter without an error, so nothing guarantees that the JSON arguments for your lookup tool follow the schema you supplied. When you need the schema enforced, use structured outputs in the native Claude API.

The loud one is `tool_choice`. On some Claude models, a value that forces a tool call returns a 400 error. That covers both `"required"` and naming one specific function. Set `tool_choice` to `"auto"` instead.